**Splitting an agent's spend by model**

Hannah manages a platform team and wants to see which models her migration agent used and roughly what each cost, including work done by subagents. She also wonders whether the numbers can go straight to finance.

The Python Agent SDK provides `model_usage` on `ResultMessage`, a dict that maps model names to per-model usage. It counts every model call made through the query pipeline: the main loop, subagents, and internal calls such as compaction and Workflow agents. Certain helper calls outside that pipeline, token-counting requests among them, are left out. The figures are an estimate and not authoritative billing, so they suit her team's breakdown but should not be handed to finance as the bill.

```python
def per_model(msg):  # msg is a ResultMessage
    for name, u in (msg.model_usage or {}).items():
        print(name, u["inputTokens"], u["outputTokens"], u["costUSD"])
```